Benchmarking results, flamegraphs, and performance comparisons are the three things that a user can dive into with one performance testing plugin in the Claude marketplace, going by what its listing states. That plugin is CodSpeed. Its page at claude.com/marketplace/plugins/codspeed names all three together and credits CodSpeed as the maker.